# Four misconceptions about system messages in the middle of a Claude conversation

The Claude Messages API accepts `role: "system"` messages inside `messages`. Adding `clear_at: "next_user_message"` makes one turn-scoped, so that its text stops reaching the model once a user message follows. That option is in beta and needs the `mid-conversation-system-clear-at-2026-08-21` header.

**"The reminder disappears as soon as Claude replies."** Only a user message clears it. An assistant turn paused with `pause_turn` adds none, and neither does a server-side tool loop, so the text is still present on the continuation. In a client-side loop the `tool_result` message does clear it, and keeping it visible means appending it again after every such message. On Claude Sonnet 5.5, which might ignore a reminder that follows every tool result, send it less often.

**"I can use `clear_at` to withdraw a tool for one turn."** Turn-scoped messages carry text alone, as a string or `text` blocks. Including `tool_addition` or `tool_removal` yields a 400 error ("a turn-scoped system message supports text blocks only"), and `output_config` yields another ("output_config is not permitted on a turn-scoped system message"). Both kinds of change go in a separate system message without `clear_at`.

**"A one-off instruction should be deleted afterward."** Removing a sent message changes the history and invalidates the cache from that point. Mark one-turn guidance as turn-scoped the first time you send it, then leave it where it is:

```json
{ "role": "system", "clear_at": "next_user_message", "content": "Return only the SQL query this time." }
```

**"System messages in the history can't be cached."** One that is not turn-scoped can be. After it enters the conversation it is stable history. On the following turn, a breakpoint moved beyond it, by hand or by automatic caching, lets it be read from cache as any other turn would be.